**Q: If the Minecraft server restarts mid-demo, the Agent Battle bot comes back by itself, right? I'd rather not babysit it.**

Right. The mineflayer bot in the Agent Battle workshop (anthropics/cwc-workshops) reconnects automatically if the Minecraft server restarts, using a 3-second backoff, meaning a 3-second wait before it tries to connect again. You don't have to relaunch `bot.js` by hand just because the server restarted. To look at the connection, read the bot's state from its HTTP API on port 8088, whose JSON snapshot includes a top-level `connected` field:

```bash
curl -s localhost:8088/state | jq .
```